**Beta badge, Beta token, Connect tokens: markers on a tunnel's page**

The **Beta** badge, the **Beta token**, and the **Connect tokens** section are the three things to look for on an MCP tunnel's page in claude.ai. A research preview tunnel shows the badge or the token, or its page has no **Connect tokens** section at all. Any one of these signs identifies it. A Claude Enterprise organization that has such a tunnel should read the guidance on upgrading from research preview before adding another MCP server.